**Q: Product manager here. I spend too long copying numbers out of our analytics dashboards. Can Claude grab them for me?**

Pulling metrics from analytics dashboards is a listed use of Claude in Chrome. Claude Academy titles the example "Pull metrics from analytics dashboards," tags it Product, and lists it at 10 minutes. It appears on the use cases page at academy.claude.com/use-cases, under the heading "More ways to use Claude." That heading, separate from the Claude.ai and Claude Cowork groups, is the one containing the Claude in Chrome use cases.